A museum's collections team has Claude catalogue objects in desktop inventory software. Timing traces show a slow pattern: Claude sends a click and a keystroke, gets two `OK` replies, and then spends a whole extra API call asking what the screen looks like.

With the computer use tool (`computer_toolset_20260801`), several actions in one response make up a batch action. When a batch doesn't end with `screenshot`, the application can capture the screen itself and add it as an extra `image` block on the batch's last `tool_result`:

```json
{
  "type": "tool_result",
  "tool_use_id": "toolu_01Ppr3sZ3TnE9m6VUu4RyH2K",
  "toolset_name": "computer",
  "content": [
    { "type": "text", "text": "OK" },
    {
      "type": "image",
      "source": {
        "type": "base64",
        "media_type": "image/png",
        "data": "iVBORw0KGgo..."
      }
    }
  ]
}
```

Claude then always receives the current screen state, which saves a round trip compared with waiting for it to ask. The team can also say in the system prompt that every batch should end with a screenshot.